**LocalDNS on AKS and self-hosted Claude Managed Agents**

LocalDNS is a DNS proxy on each Azure Kubernetes Service (AKS) node, and AKS might enable it automatically. In the `closed` and `gateway` egress modes, a sandbox able to reach it doesn't start, so disable it in every pool that can run sandboxes or the egress gateway. Save Microsoft's LocalDNS configuration template as `localdns.json` and set the top-level `mode` to `Disabled`. New pools take `--localdns-config ./localdns.json` on `az aks nodepool add`. For an existing pool:

```bash
az aks nodepool update --resource-group my-group --cluster-name my-cluster --name mypool \
  --localdns-config ./localdns.json
```

The update reimages nodes, which stops running commands but keeps `/workspace` files.